A request that works on the current Claude model may be rejected by a cheaper tier because of the `thinking` configuration it carries. Effort differs across models as well: each has its own default and range, so a fixed level written into code is the wrong starting point after a swap. Some tiers lack `effort` support, and for those there is nothing to sweep, only one default to evaluate. Verifying supported parameters and effort levels before the swap is how the stepping-down method for the Claude API accounts for these differences.